**If I only send a new name when updating a Bundle credential, do the other settings get wiped?**

No. In the Claude Tag API (beta, Claude Enterprise organizations only), a Bundle credential is a stored secret that lets Claude call an outside service from Slack. You update one to rotate its secret or to change its name, hosts, or paths, and any field you omit keeps its current value. Lists need more care: a list you send replaces the stored list instead of being merged into it. If you send `allowed_hosts` or `path_prefixes`, include every entry you want to keep, because existing entries missing from your list are gone after the update.